**One thread paused for spend, another still busy**

Seeing a paused subagent next to a working one is normal once a Claude Managed Agents (beta) multiagent session hits its shared budget cap. Threads, the separate event streams that the coordinator and its subagents run in, do not halt together; a thread with a request in flight can finish it after a sibling has paused. A client should also expect an ordering at the session level, where a thread waiting on `requires_action` takes precedence over the cap. Each thread paused for spend reports `stop_reason: budget_reached`.